The Enterprise Admin API key is the credential that the Plugins API requires, and it is created in claude.ai by the primary owner of the Claude Enterprise organization. The owner does this on the API settings page, reached by choosing **API** under **Organization settings**. The page's direct address is `https://claude.ai/admin-settings/api-access`.